A user who belongs to several organizations carries the same account-level instructions into each of them. On Claude Enterprise, those shared settings are encrypted with Anthropic's key, and so is account data such as a device name, profile picture, email address, or the user's name. An organization's customer-managed encryption key (CMEK) doesn't cover any of these. The shared settings in question are Cowork **Global instructions** and **Instructions for Claude** under Personal preferences.